A customer-feedback digest pulls forum posts through an MCP server and passes notes between session threads. Its developer reasons that, since none of that text comes from him, it cannot affect which actions the server lets the agent take.

The first half is right and the conclusion is wrong. Under the `auto` permission policy in Claude Managed Agents, the server evaluates every tool call against the session's content so far. A tool result, a fetched webpage, an MCP server's response or a message between session threads does not count as the developer's intent. The server can still read all of these, and their text can influence a decision, even toward allowing a call.

A forum post can therefore play a part in an evaluation. For any tool whose calls a person must review first, he sets `always_ask` in the agent toolset's `configs`:

```json
{ "name": "bash", "permission_policy": { "type": "always_ask" } }
```